Chat history in Claude for Google Workspace, the beta sidebar for Google Docs, Sheets, and Slides, is saved in your browser, per file. A conversation will not be there in a different browser, in a private window, after you clear site data, or in a copy made with File, Make a copy. Collaborators cannot see your chat. They do see Claude's edits in the file and in version history, attributed to you.